`TextBlock` is the type of a text content block in a Claude response in the Anthropic C# SDK, and its `Text` property holds the words. One route to these blocks unwraps each entry of `response.Content` through `.Value` and filters with `OfType<TextBlock>()`, which needs `using System.Linq;`. The other route calls `TryPickText` on each block. Below, `response` is the result of `client.Messages.Create`.

```csharp
foreach (var text in response.Content.Select(b => b.Value).OfType<TextBlock>())
{
    Console.WriteLine(text.Text);
}
```